**Q: Design docs always leave things out. How did Anthropic get its automated design review to see beyond the document it was given?**

Anthropic connected its automated project security review (PSR) application to an internal knowledge index. Deputy CISO Jason Clinton wrote on July 21, 2026 that the index provides much deeper context across organization-wide policies, past decisions and related systems. That gives the team a better understanding of potential risk and captures information missing from the PSR itself. Clinton says this one implementation saved the majority of the application security (AppSec) team's time. The team also created a Claude Code skill, which allowed Claude to fan out further and capture additional context wherever it lived.